The Zoom Phone Audio Library endpoints each carry three variants of their granular OAuth scope in the scopes reference of the Zoom plugin for Claude (anthropics/knowledge-work-plugins): one with no suffix, one ending in `:admin` and one ending in `:master`. "Get an audio item" shows the full set:

```
phone:read:audio
phone:read:audio:admin
phone:read:audio:master
```

Four other Zoom Phone groups differ. Auto Receptionists, Billing Account, Blocked List and Call Handling list only the `:admin` and `:master` forms for their endpoints.